**Custom connector: address format for tunneled servers**

A custom connector in claude.ai is needed once for each MCP server behind a Claude Enterprise MCP tunnel. Its URL joins the route name, the tunnel domain shown on the tunnel's page, and the server's path:

```text
https://docs.abc123.tunnel.anthropic.com/mcp
```

Here `docs` is the route name, `abc123.tunnel.anthropic.com` is the tunnel domain, and `/mcp` is the path. When you deploy another install of an existing tunnel, skip each server that already has a connector.